# One file, two moments: a Safety Case before and after it closes

In Enterprise Frontier Safeguards (beta), a Safety Case keeps a single file for its whole life. On Amazon S3 that file is `review-cases/<id>.json` in your Case bucket, and Anthropic rewrites it in place. This excerpt shows a case on arrival:

```json
{
  "id": "rvc_01Hq3Zt8KpWv5NcR2yLbXs7D",
  "status": { "type": "open" },
  "created_at": "2026-11-23T18:42:07Z",
  "updated_at": "2026-11-23T18:42:07Z",
  "enforcement_action": null
}
```

The response window is 7 calendar days counted from `created_at`, the UTC time of sending. `enforcement_action` is `null` here. An object in that field would name, in its `type`, an action that Anthropic had already taken before sending the case, and it should raise an alert.

Suppose the team writes its response under `review-responses/`, named with the same `rvc_` ID. After Anthropic closes the case, `updated_at` shows the time of the update and the status reads:

```json
"status": { "type": "closed", "reason": { "type": "responded" } }
```

`responded` confirms that Anthropic has the response. Without a valid response in the window, the type would be `window_ended`, and a case that Anthropic ended before the 7 days ran out shows `ended_by_anthropic`. The `reason` key, which an open file lacks, can also be `null` when Anthropic gave no reason.

Two consequences follow from the in-place update. First, an Amazon EventBridge rule that matches `PutObject` and `CompleteMultipartUpload` from AWS CloudTrail data events on `review-cases/` and `review-notices/` can match this file more than once, so only `status` tells a handler whether the case is open or closed. Second, the file has to stay where Anthropic left it. Don't move or edit it, and don't delete it while it's open, because Anthropic writes no closed file if it can't find a valid one.